The message of a `too_many_connectors` error says whether listing without the `enabled` filter will help. This HTTP 400 error comes from List Connectors (`GET /v1/organizations/connectors`), the Claude API endpoint that lists the remote MCP servers an organization has added, and a plain retry does not fix it. `enabled` is the optional query parameter that keeps only connectors whose on/off switch has a given value. The endpoint is in beta for Claude Enterprise organizations only, not for Claude Platform (Claude Console) organizations or those with HIPAA readiness enabled.